Results of the memory tool's `view` command come in two formats in the Claude API's sample interaction (Claude 4 and later models). Viewing `/memories` yields a listing up to 2 levels deep, without hidden items or `node_modules`, where each line has a size, a tab and a path:

```text
4.0K\t/memories
2.0K\t/memories/refund_policies.xml
```

Viewing a file yields text that opens with "Here's the content of", the path, and "with line numbers:". Every line after that begins with its line number and a tab. The application produces both results.